A portfolio manager at a pension fund reads a draft initiation report and wants to know where the low and high ends of the peer-based valuation came from. The draft followed Task 3 (Valuation Analysis) of the initiating-coverage skill in anthropics/financial-services, which builds the range from the peer group's statistics.

The target's next-twelve-months (NTM) EBITDA, taken from the financial model, is multiplied by the peers' NTM EV/EBITDA multiple to get an implied enterprise value (EV). The median gives the central figure, the 25th percentile the conservative one and the 75th percentile the optimistic one. The workflow's example uses made-up figures:

```
Implied EV = $550M × 13.8x = $7,590M
Implied EV = $550M × 12.5x = $6,875M
Implied EV = $550M × 14.1x = $7,755M
```

The lines are median, 25th and 75th percentile in that order. The last two bound the comps valuation range, $6,875M to $7,755M.